**Facilitator's guide: a planning workshop for enterprise Agent Skills on Claude Platform**

Use this outline with team leads who are deciding which Agent Skills (directories of `SKILL.md` instructions and bundled files for Claude) to build first.

**Round 1: collect workflows.** Ask each lead three questions. Which tasks does the team repeat often? Which ones tend to go wrong? Which ones need specialized knowledge? Workflows that match any of these are possible Skills.

**Round 2: attach roles.** Write an organizational role next to every workflow, then decide which ones are real candidates.

**Round 3: keep the scope tight.** Someone may propose a single multipurpose Skill for a whole team. Steer toward narrow, workflow-specific Skills at this stage. For a sales team, that means beginning with `formatting-sales-reports`, `querying-pipeline-data`, and `updating-crm-records` as separate Skills. Consolidation into role-based bundles comes later, as patterns emerge across the organization.

**Round 4: agree on the merge rule.** Record the condition now so that it isn't debated later. The three sales Skills may become `sales-operations` only when the merged Skill's evaluations confirm performance equivalent to the Skills it replaces. The same test applies to any other consolidation.

**Round 5: agree on the growth rule.** Starting narrow produces many Skills, and the number loaded at once needs a limit. Set it by measurement. Each time a Skill joins an active set, run the evaluation suite and check recall accuracy, which is how dependably Claude selects the relevant Skill. When performance degrades, stop adding.

**Output of the session.** Participants leave with a list of narrow candidate Skills, the role that each one serves, and the two written rules.